A game studio generates quest dialogue with Claude from a GitHub Actions job, an ECS service and developers' laptops. The build engineer has been planning to copy one secret into all three places.

SigV4 authentication on Claude Platform on AWS signs requests with AWS credentials, configured by a method that the SDK supports. The AWS default credential provider chain includes:

* environment variables `AWS_ACCESS_KEY_ID`, `AWS_SECRET_ACCESS_KEY` and `AWS_SESSION_TOKEN`
* the shared credentials file `~/.aws/credentials`
* the shared config file `~/.aws/config`, including SSO and `credential_process`
* web identity through `AWS_WEB_IDENTITY_TOKEN_FILE` and `AWS_ROLE_ARN`, for IRSA and GitHub Actions
* ECS container credentials
* the EC2 instance metadata service (IMDS)

The CI job fits web identity, the service fits container credentials, and laptops can use SSO. This command verifies that credentials work:

```bash
aws sts get-caller-identity
```